**`amount` and `period` validation on the approve endpoint**

`amount` and `period` are body fields of the Claude Enterprise Admin API endpoint that approves spend limit increase requests. `amount` is the new per-user limit in minor units, sent as a non-negative integer decimal string. A negative, fractional or otherwise invalid decimal string produces a 400. `period` defaults to `"monthly"`, and any other value produces a 400 with the message "period: not yet supported". This API is in public beta for organizations on Enterprise plans with usage credits enabled.